**Threshold-based progress reminders for Claude agents**

A threshold-based progress reminder is Anthropic's beta pattern on the Claude API for agents that fall silent during a long run of tool calls. The application keeps a tally of consecutive steps in which the user was shown nothing. When the tally reaches several steps, it adds a turn-scoped system message, an instruction lasting until the next user message, that asks Claude for an update. Steps before the threshold get no reminder, so the instruction arrives only when it's needed. The pattern uses the betas `thinking-display-updates-2026-08-18` and `mid-conversation-system-clear-at-2026-08-21`.